Pattern 5 of the Zoom plugin's guide "Retrieve Meeting Details and Subscribe to Events" is polling the Zoom Reports API. It relies on the `zoom-rest-api` skill only, which makes it the one pattern of the five with no second skill chained after it. The guide, part of a partner-built plugin for Claude, assigns this pattern to historical data and batch processing.